While building a tool that writes podcast show notes on Claude Managed Agents, a solo developer pipes the session's event stream into a text file and scrolls through it to see what the agent did. That file is unnecessary, because the Anthropic Console has a live trace view for every session, where tool calls and messages stream in real time. Printing its address right after creating the session makes the run one click away. In TypeScript, with `session` as the object returned by `client.beta.sessions.create()`:

```ts
console.log(
  `https://platform.claude.com/workspaces/${workspace}/agents/sessions/${session.id}`,
);
```

The general pattern is `https://platform.claude.com/workspaces/{workspace}/agents/sessions/{session_id}`. The `workspace` value must be the workspace that the API key belongs to. The literal `default` is right only if the key belongs to the organization's Default workspace; any other workspace is identified by its ID.